**Finding Agent SDK audit events in an observability backend**

Someone looking in a backend for a Claude Agent SDK agent's tool decisions, tool results, MCP server connections, or permission mode changes should look among the OpenTelemetry log records. Their exported names are longer than the short names `tool_decision`, `tool_result`, `mcp_server_connection`, and `permission_mode_changed`. A record for a tool result is called `claude_code.tool_result`, and one for an allowed or denied call is called `claude_code.tool_decision`. The added part is the same for all four: the `claude_code.` prefix.